`/rewind` in Claude Code gained the ability to reach past a `/clear` in version 2.1.191 (June 24, 2026). With that support, the command can resume a conversation from a point before `/clear` was run. A user on 2.1.191 or later who has run `/clear` can therefore type `/rewind` to pick the earlier conversation back up.